**Campaign Tools and Falcon Guard Tools Compared**

Among the tools that the Local Falcon plugin offers to Claude, two groups, campaigns and Falcon Guard, include pause and resume actions as well as report tools. Local Falcon appears in the Claude marketplace (claude.com/marketplace/plugins/local-falcon) under the description "AI visibility and local search intelligence platform". Its listing counts 37 tools covering geo-grid rank tracking, competitor intelligence, campaign management, Google Business Profile monitoring, and AI search visibility tracking, and it claims that they make Claude a full-service local search and AI visibility analyst.

| Verb in the name | Campaign tool | Falcon Guard tool |
|---|---|---|
| create or add | `createLocalFalconCampaign` | `addLocationsToFalconGuard` |
| run | `runLocalFalconCampaign` | none listed |
| pause | `pauseLocalFalconCampaign` | `pauseFalconGuardProtection` |
| resume | `resumeLocalFalconCampaign` | `resumeFalconGuardProtection` |
| reactivate | `reactivateLocalFalconCampaign` | none listed |
| remove | none listed | `removeFalconGuardProtection` |
| list reports | `listLocalFalconCampaignReports` | `listLocalFalconGuardReports` |
| get a report | `getLocalFalconCampaignReport` | `getLocalFalconGuardReport` |

Both groups have a pause tool, a resume tool and a pair of report tools. They differ elsewhere. The campaign group has a run tool, and it has a reactivate tool separate from its resume tool. The Falcon Guard group has a remove tool, and its add tool names locations as the thing being added.

The spelling of the names also differs. All seven campaign tools shown contain "LocalFalconCampaign". Of the six Falcon Guard tools shown, the two report tools contain "LocalFalconGuard", while the four action tools use "FalconGuard" without the word "Local".